GKE support in the `cma-sandboxes` Helm chart for Claude Managed Agents (beta) is tied to versions: 1.35, or 1.36.3-gke.1767000 or a later 1.36 release. The cluster also needs a maintenance exclusion that blocks minor version upgrades, because sandboxes can fail after an automatic move to the next minor version. An exclusion lasts at most until the minor version's end of support. Before it ends, upgrade the cluster yourself, following "Upgrading a GKE cluster" in the chart's install guide.